Credential resolution in a Claude Platform on AWS client follows the standard AWS precedence chain, which has four steps:

1. Explicit constructor arguments.
2. The environment variables `AWS_ACCESS_KEY_ID`, `AWS_SECRET_ACCESS_KEY` and `AWS_SESSION_TOKEN`.
3. The shared profile.
4. An assumed role or instance metadata.

Earlier entries take priority over later ones. The credentials found this way are what the client, for instance `AnthropicAwsClient` in C#, uses to SigV4-sign its requests to the Anthropic-operated service.